Stack Internal, the plugin made by Stack Exchange, Inc., holds the Verified developer tier in the Claude marketplace. The tier is a label about who makes a plugin, and the listing explains it in one line: "Verified plugins come from developers whose identity Anthropic has verified." For Stack Internal, the label means that Anthropic has verified the identity of the plugin's developer.